A front-end developer at a small design studio is about to use a CSS feature on a client's site and wants to know whether the browsers that the client's customers use will support it. She works with Claude during the day and would like it to look up current web platform documentation.

The MDN connector, listed in the Claude marketplace, addresses this. It is the official MDN Claude Connector. According to its listing, it "provides up-to-date search and retrieval of MDN’s web platform documentation and Browser Compatibility Data." Her question concerns both of those: how the feature is documented and which browsers support it.

To get it, she opens the MDN listing at https://claude.com/marketplace/plugins/mdn and selects "Add to Claude", which opens in a new tab.